Anthropic's Claude Code Analytics API belongs to the Admin API and gives organizations on the Claude Platform daily Claude Code productivity numbers for each user. Its counterpart, the Claude Enterprise Analytics API, is for Claude Enterprise organizations and reports engagement, adoption, and cost data across the whole organization, spanning chat, projects, Claude Code, and other Claude products. The product that the organization manages determines which of the two applies.